`connectors()` and `plugins()` are two resources under `client.beta().organization().analytics()` in the Anthropic Rust SDK. Each is in beta and has one method, `list`. On `connectors()`, `list(ConnectorListParams)` calls `GET /v1/organizations/analytics/connectors` and returns `Page<BetaAnalyticsConnectorActivity>`. On `plugins()`, `list(PluginListParams)` calls `GET /v1/organizations/analytics/plugins` and returns `Page<BetaAnalyticsPluginActivity>`.

```rust
// params: ConnectorListParams -> Page<BetaAnalyticsConnectorActivity>
client.beta().organization().analytics().connectors().list(params).await
```